Deploy jobs in GitHub Actions can have their Claude API access tied to one deployment environment under Workload Identity Federation. One half of the setup lives in GitHub, where the environment is gated with required reviewers. The other half lives in the federation rule, which matches the subject that the environment's runs present. For an environment called `production`, the rule sets `subject_prefix: "repo:your-org/your-repo:environment:production"`.